**Q: The Zoom plugin's meeting-events sample seems to hold everything in memory. That's not meant to go to production as is, is it?**

Right. The webhook server in the Zoom plugin's "Meeting Details with Event Subscription" example, part of the anthropics/knowledge-work-plugins repository, tracks meetings in a JavaScript `Map` called `meetingState`, with the meeting ID as the key. The start handler writes an entry with `meetingState.set`, the other handlers read it with `meetingState.get`, and post-meeting processing removes it with `meetingState.delete`. A comment on the declaration says to use a database in production.

```javascript
// Store meeting state (use database in production)
const meetingState = new Map();
```